A genealogy app has an agent that traces a family line by looking up a record, reading it, and deciding what to search next. Some sessions wrap up quickly and others wander through distant cousins. The developer's workaround is a sentence in the prompt asking Claude to keep the whole job short.

Claude Platform has task budgets for this situation. A task budget is a token budget that spans a full agentic loop, meaning the entire sequence of steps the agent takes to finish the job. In the Messages API it is set with `output_config.task_budget`.

The scope is what makes it fit: `max_tokens` limits one response, whereas the task budget concerns the family search from start to finish. The budget is advisory, so the developer should treat it as guidance for the loop and should not count on it as a hard cutoff.